**How to stop a running agent in Claude Managed Agents**

No single control in Claude Managed Agents (beta) halts everything, so work through these steps in order.

1. **Send `user.interrupt` by itself.** This event stops the model response immediately, although a tool call that is already running can complete first. Anything the agent has done or sent stays done.
2. **Handle the schedule.** If a deployment starts this agent on a schedule, pause the deployment so that no new scheduled run begins. Manual runs remain possible while it is paused. Archive the deployment to end the schedule permanently. Neither action touches sessions that are already running.
3. **Rotate any key that might be exposed**, at the service that issued it. Archiving or deleting the vault or credential pulls the secret from running sessions without a restart, but allow for a delay. Those sessions continue until you interrupt them, and a token that the agent already obtained with the secret remains in the sandbox.
4. **End open workflow runs.** An interrupt ends none of them, and an open run can hold the session in `running`. Send a `user.message` that asks the agent to stop its runs.
5. **Wait for `idle`.** A running session can be neither archived nor deleted. An idle session resumes on your next message.
6. **Archive the session.** Archiving preserves the history and blocks new events. Delete the session once the history is no longer needed. Deletion is permanent and removes the record, the events and the sandbox.

Archiving the agent itself is not a substitute for this procedure, because the agent's running sessions carry on after it is archived.